A two-person startup has two speed problems. One founder wants a second opinion on his plan to rewrite a single sorting function; the other suspects that their whole data layer needs restructuring. They want to know which AI tool suits each job.

Anthropic's article "Optimize code performance quickly," dated October 6, 2025, splits the choice by scope. It recommends Claude.ai, the free web interface, for investigating a specific slow function, validating an optimization approach or getting quick analysis without environment setup. It adds that the browser interface suits sharing optimization ideas with others and getting second opinions on performance tradeoffs, which covers the first founder. For performance challenges that span multiple files or require architectural changes, like the second founder's, the article recommends Claude Code, the agentic terminal coding tool that implements optimizations across multiple files.